Overlapping views with inconsistent definitions, and bloated collections of metrics and dashboards, are the outcomes Anthropic associates with two older ways of giving employees self-service analytics. The inconsistent views often come from wide and denormalized tables as a business grows, an approach that also offers little to staff who would rather not learn SQL. The bloat comes from ringfenced environments, where teams silo their work and the long tail of business questions often goes unanswered. Anthropic makes this comparison in its June 2026 article "How Anthropic enables self-service data analytics with Claude".